The `incident-triage-runbook` skill, in the "Ship Your First Managed Agent" workshop of Anthropic's anthropics/cwc-workshops repository, has a branch for incidents where no deploy lines up with the metric change. In that case the runbook says the paged service "may be a victim" of something else. The agent checks the `db_pool_utilization` metric across the checkout, cart, auth and inventory services, and then the upstream dependencies `db-primary`, `db-inventory` and `idp.internal`. The step ends with its goal: "Find what moved first."